**Getting a Claude review only on request**

Some teams want Claude to review a GitHub pull request only when a person asks. Commenting `@claude review` on the PR is that request, and on-demand review is one of three timing settings. The other two are automatic: a single review when the pull request is opened, or a review each time someone pushes to it. These settings belong to Code Review, the Anthropic-hosted service for Team and Enterprise plans, and the Claude organization's Owner chooses among them.